Using Skills through the Claude API involves turning on the feature, allowing code to execute and downloading whatever files result. Each need has a matching beta header: the feature is switched on by `skills-2025-10-02`, code execution by `code-execution-2025-08-25`, and file downloads depend on `files-api-2025-04-14`. Anthropic's Claude Skills Cookbook, in the anthropics/claude-cookbooks repository, is the guide that describes these three as required for Skills.